The cache read multiplier in Claude prompt caching sets what a request pays for tokens served from an existing cache entry, and it is not the same on every model. The standard value is 0.1 times the base input price. Claude Fable 5.2, Claude Mythos 5.2, Claude Fable 5.1 and Claude Mythos 5.1 use 0.025x instead. Claude Opus 5.6, Claude Opus 5.5, Claude Sonnet 5.6 and Claude Sonnet 5.5 use 0.05x. Because of these exceptions, a cost estimate has to name the model before it names a cache read price.